Five questions to an aerospace customer are still unanswered, yet Ingrid, a general manager planning capacity, wants to know now whether the job looks worth pursuing.

The intake form contract in Anthropic's claude-for-manufacturing plugin gives her an answer. The `recommendation` field (`bid`, `no_bid` or `partial`) is never withheld because questions are open. It is scored on what is known and marked as tentative:

```yaml
recommendation: bid
recommendation_provisional: true
```

Alongside it, `would_change_recommendation` names the specific answers that would move it: each open question, the line it affects, and what that line's recommendation becomes under which answer.

If Ingrid sees a null recommendation, it means the `customer-inquiry-intake` skill could not score at all. It does not mean the skill is waiting for the customer.